An old build box at a sheet-music publisher has Docker on it, and typing `docker-compose` works. A developer assumes it is ready to host a score-cataloging agent for testing and wants to know what else could be missing.

To start self-hosted Claude Managed Agents with Docker Compose, which is a development setup, she needs these things:

- The release archive, with access to the download requested through the Anthropic account team.
- A Claude API key created in the Claude Console. The server uses it for model calls.
- The latest version of Docker Engine with the Compose plugin.
- `openssl` and the `ant` CLI, on the machine where Docker runs.

Her box may fall short on the third item. The required command is `docker compose`, with a space, which comes from the plugin. The older `docker-compose` isn't the one to use.